Getting the full main-loop output token count of a `query()` call in the TypeScript Claude Agent SDK means adding, not overwriting. A call may produce more than one result: streaming input mode emits one per user turn, and in single message input mode background work can add another. Each result's `usage` covers just its own turn and just the top-level loop, so keeping only the last value would drop earlier turns. The value to sum across all results is `message.usage.output_tokens`.

```typescript
if (message.type === "result") {
  resultOutputTokens += message.usage.output_tokens;
}
```